**Q: My findings go deep into one specific system but probably don't generalize. To count as strong basic science, don't they need both depth and broad generality?**

Either one can be enough. The Optimization Function Selection reference of the scientific-problem-selection skill, in Anthropic's bio-research plugin, scores basic science on two axes, how much was learned and how general the object of study is, and treats them as either/or. When reviewers demand broad generality from work that is specific but deep, the reference calls it "within-category confusion": they believe both axes are required. Its remedy is to acknowledge the limit openly, with wording like "While this may not be universal, the depth of mechanistic insight scores highly on the learning axis."